**Reaching registries and other hosts from a shared environment**

Installing from PyPI, crates.io, npm, or Yarn in a shared Claude Code cloud environment takes one checkbox when the unified HIPAA configuration is applied and network access is **Limited**. That checkbox also covers a few more hosts, including `raw.githubusercontent.com` and Ubuntu's package archives, though sessions get less than the full default allowlist. It is labeled **Allow package managers**. Any other host, for example `registry.example.com`, has to be entered by exact name, and the Owner does that in **Allowed domains**. The two fields work alone or together.